Kenji runs the reverse proxy in front of his company's OpenTelemetry collector and has to add a route for the spans that Anthropic's API sends. He needs the exact path. The `anthropic_beta_telemetry_destination` data source in the Anthropic Terraform provider has two URL attributes, and he has to read both. `traces.endpoint_url` is the full URL that the API posts traces to, exactly as registered, or `null` if the destination doesn't have one. When it is `null`, the API posts traces to the destination's top-level `endpoint_url`, the base URL, with `/v1/traces` appended.

```hcl
data "anthropic_beta_telemetry_destination" "edge" {
  destination_id = "tdst_..."
}

output "traces_url" {
  value = data.anthropic_beta_telemetry_destination.edge.traces.endpoint_url
}

output "base_url" {
  value = data.anthropic_beta_telemetry_destination.edge.endpoint_url
}
```

A non-null `traces_url` is his route; otherwise it is `base_url` followed by `/v1/traces`.